**Is updating a telemetry destination a PATCH?**

*Q: I'm tracing HTTP traffic from the Anthropic TypeScript SDK and assumed that editing a telemetry destination would be a PATCH or PUT. What do the single-destination calls actually send?*

A: The update is a POST. The beta resource `client.beta.organization.telemetryDestinations` has three methods that work on /v1/organizations/telemetry_destinations/{destination_id}:

```ts
await client.beta.organization.telemetryDestinations.retrieve(destinationID, { ...params });
await client.beta.organization.telemetryDestinations.update(destinationID, { ...params });
await client.beta.organization.telemetryDestinations.delete(destinationID, { ...params });
```

`retrieve` sends GET and `update` sends POST, and each resolves to a `BetaTelemetryDestination`. `delete` sends DELETE and has its own return type, `BetaDeletedTelemetryDestination`. In all three, the destination ID is the first argument.